**Q: A colleague told me every paid Claude plan comes with API credits now. Is that true for Pro and Enterprise?**

Your colleague overstated it. Pro and Enterprise plans aren't eligible for the monthly Claude API credits, and neither is the Free plan. The plans that qualify are Max, Ultra, and Team, including discounted Team plans.

Holding one of those plans isn't sufficient alone, because two further conditions apply. First, the plan has to be active and in good standing. Second, there's a waiting period for new subscribers, who can claim the credits only after 7 days on an eligible plan.